**Checking what a Claude Code mod draws, without a session**

A developer whose Claude Code mod draws a pane with buttons or text fields can exercise that interface in an automated test, with no session, sign-in or network. The test needs one of the mod's render sites drawn by the mod's `ui.render` hook, plus a way to press elements, type into them and look them up. `$.ui.mount` supplies both: awaiting it in a `.test.ts` file produces the drawing and hands back a handle whose methods include `press`, `input` and `find`.